**Does `{"header": true}` mean the same thing when I create a credential and when I update one?**

No, and the difference is what happens to the field you left out. `injection_location` is the object on a Claude Managed Agents (beta) environment variable credential that says whether the secret is substituted into request headers (`header`), the request body (`body`), or both.

On create, any field omitted inside the object defaults to `false`, so `{"header": true}` yields a header-only credential. On update, fields merge individually, so `{"header": true}` sets `header` and leaves `body` at its existing value. To narrow a credential that has both locations on, name the field you want off: an update with `{"body": false}` disables body substitution and keeps `header` unchanged.